A developer runs a freight-booking service where Claude reads shipping requests and replies with pickup city, weight and delivery date. Her code parses each reply and creates a booking. Every so often a reply leaves out the weight, and the pricing step that follows crashes.

Structured outputs on Claude Platform address this failure. When code parses Claude's answer, a single missing field can break whatever step comes next, so structured outputs make Claude's responses follow a specific schema that the code can parse. She describes the fields as a JSON schema, lists them under `required`, and sends the schema in `output_config.format` with `type: "json_schema"`. Claude then returns JSON that follows the schema in the response's text content block. A mismatch remains possible in rare cases.